**The Claude apps gateway IAM role on AWS**

The IAM role of Claude apps gateway is what lets the gateway forward Claude Code model requests to Amazon Bedrock. In the AWS example deployment, it needs three actions:

```json
["bedrock:InvokeModel", "bedrock:InvokeModelWithResponseStream", "bedrock:CountTokens"]
```

How the role attaches depends on the compute choice. On Amazon ECS with AWS Fargate it is the ECS task role. On Amazon EKS it is bound through IAM Roles for Service Accounts (IRSA). These permissions are scoped to Bedrock; a Claude Platform on AWS upstream uses different ones.